**Changing breakout room settings in the Zoom Windows Meeting SDK**

Timers, participant permissions and per-room user limits for breakout rooms are all set through one struct in the Zoom Windows Meeting SDK. An app declares a `BOOption`, assigns values to the fields it needs, and hands the struct to the Creator role's interface, `IBOCreator`. The call that applies it is `SetBOOption(option)`, and a bool result tells the app whether it worked. This pattern appears in the Zoom plugin's breakout rooms example in anthropics/knowledge-work-plugins.

```cpp
BOOption option;
option.IsParticipantCanChooseBO = true;
option.timerDuration = 15;  // 15 minutes
bool success = creator->SetBOOption(option);
```